**I've wired up plenty of MCP servers by address, but never on AWS. For Claude Managed Agents on Amazon Bedrock, who keeps the tool credentials and who decides what the tools are called?**

The gateway does both. In the Claude Managed Agents beta on Amazon Bedrock, an MCP server is an Amazon Bedrock AgentCore Gateway, the AWS service that gives agents their MCP tools. You identify it by its Amazon Resource Name (ARN) instead of the URL you're used to.

Credentials for the tools are held by the gateway, and the gateway also sets the tool names. Access to those tools is controlled by two things: the IAM role the session runs as and the gateway's own authorization. AWS's "Add tools and skills" page has sample requests that use gateways.